**Where a given task fits among Skills use cases**

Producing a branded presentation, compiling a report from multiple sources, or converting a document between formats falls under document automation. Generating pivot tables, running Excel analytics with complex formulas, or doing statistical analysis and visualization counts as data analysis. Automated quarterly reports, budget variance analysis and dashboards of investment performance belong to financial reporting. These three categories are the common use cases for Claude's Skills feature named in the Claude Skills Cookbook.